A client-written summary is a recap that your own code, and not the Claude API, puts in place of older messages. On models with preserved thinking, such as Claude Fable 5.1, it breaks the thinking blocks in any turns you retain after it. The prefix check, which compares returned thinking with the conversation that produced it, fails because the messages that thinking followed have been replaced. The rule holds wherever the prefix check runs, whether or not you use on-demand compaction (beta). Let the API write the summary when the retained thinking must stay valid.